Oleg has tried several frameworks for building agents and dislikes thick layers that stand between him and the model. A friend recommends looking at Anthropic's approach, and Oleg asks how Anthropic itself characterizes it.

The README for the Claude Agent SDK recipes in anthropics/claude-cookbooks uses a hardware metaphor. It calls Claude Code the closest thing to a "bare metal" harness for Claude's raw agentic power. It explains the phrase as a minimal yet complete and sophisticated interface that lets the model's capabilities show with the least possible overhead.

The README credits this to capabilities it lists for Claude Code, including breaking down complex tasks autonomously, choosing tools, and recovering gracefully from errors. The description is the README's characterization, so Oleg can test it against his own taste by working through the recipes, which run from core SDK fundamentals to multi-agent orchestration and production deployment.